`anthropic-workspace-id` names a workspace on a raw HTTP request to the Claude API. Its value is a workspace ID of the form `wrkspc_...`, and it is required when the API key is scoped to the whole organization. Admin API requests are the exception, since they refuse this header. In the cURL example, `wrkspc_...` stands in for a real workspace ID:

```bash
curl https://api.anthropic.com/v1/messages \
  -H "Content-Type: application/json" \
  -H "x-api-key: $ANTHROPIC_API_KEY" \
  -H "anthropic-version: 2026-10-21" \
  -H "anthropic-workspace-id: wrkspc_..." \
  -d '{
    "model": "claude-opus-5-6",
    "max_tokens": 16000,
    "messages": [{"role": "user", "content": "Hello"}]
  }'
```